Rafael is a freelancer about to hand over an invoicing app to a client. The function code works, but he has no infrastructure definition he trusts, he wants to run it on his laptop first, and he is nervous about pushing a broken template live.

The AWS Serverless Deployment skill, one of three skills in the AWS Serverless plugin from the Claude plugin marketplace, handles this stage. It does infrastructure-as-code generation, which gives Rafael his resource definitions as files. It performs SAM template validation, so a template can be checked before release. It supports container-based local testing for his laptop run, and it handles production deployment workflows for the final push. With AWS CLI credentials and SAM CLI set up, he can start with a prompt such as "Deploy my serverless app using SAM".